**Four mistaken beliefs about sharing an AWS KMS key across Anthropic workspaces**

An AWS KMS key can serve as the customer-managed encryption key (CMEK) for an Anthropic organization on Claude Platform. Four wrong assumptions about workspace access to that key are corrected below.

*"After CMEK setup, only the workspace I had in mind can use the key."* The key policy written during setup is open to every workspace in the organization. Narrowing it is optional, and it is done by adding a condition to the key policy that names the permitted workspaces.

*"I can attach the key now and list the workspace later."* The condition identifies each workspace by its compartment ID, held in the `kms:EncryptionContext:anthropic:compartment_uuid` list. A workspace missing from that list cannot use the key, which is why its ID has to be in the policy before the key is attached to it.

*"The limited statement goes in beside the original."* It is a replacement. The policy's existing statement with the `Sid` `AllowAnthropicCMEKCrypto` is removed and the workspace-limited version, which carries the same `Sid`, stands in its place. The swap is not the whole job for a key that already protects data, because such a key needs one more statement in its policy.

*"On Claude Enterprise I have to collect many compartment IDs."* A Claude Enterprise organization has a single compartment ID. To find it, go to claude.ai, open **Organization settings**, then the **Data and privacy** page (https://claude.ai/admin-settings/data-privacy-controls), and copy the value from your key in the **Encryption keys** section.